**Reaching Opus 5.6 and Sonnet 5.6 from Claude Code**

Opus 5.6 and Sonnet 5.6 should be used with Claude Code v2.1.354 or later; `claude update` brings an older install up to date. They are the versions behind the `opus` and `sonnet` aliases on Microsoft Foundry, Google Cloud's Agent Platform, Amazon Bedrock, Claude Models on Google Cloud (Anthropic managed), Claude Platform on AWS and the Anthropic API, barring exceptions like an organization that hasn't allowed them. Claude apps gateway differs: the version each alias gives is set by the gateway.